Shipping an update to a plugin that is already in Anthropic's directory for Claude takes no second submission. Each new commit is detected and scanned by the directory, and existing users of the plugin receive it only after it's published. What sets this in motion is the developer's ordinary release step: a merge to the tracked branch.